**Avoiding the current directory as the agent's workspace**

Whatever directory you launch from becomes the working directory of a Claude Managed Agents (beta) `ant` worker if you don't specify one. On Linux, match Anthropic's cloud sandboxes, which keep skills and repositories in `/workspace`. The worker reads two variables that you export beforehand: `ANTHROPIC_ENVIRONMENT_KEY` (the Claude API environment key) and `ANTHROPIC_ENVIRONMENT_ID` (an `env_...` value). It keeps polling the self-hosted environment's queue until stopped. Prepare the directory, then pass it through `--workdir` to `ant beta:worker poll`:

```bash
sudo mkdir -p /workspace && sudo chown "$USER" /workspace
ant beta:worker poll --workdir /workspace
```